Requiring the model to call a tool through a request parameter is possible on Claude Opus 5 and impossible on Claude Fable 5.2. A pipeline that relied on that guarantee starts receiving 400 errors once its model ID becomes `claude-fable-5-2`. The parameter responsible is `tool_choice`, with a value of `any` or `tool`. Use `auto` with an explicit instruction and `strict: true` tools, or use JSON outputs. Organizations with customer-managed encryption keys have neither strict tools nor JSON outputs on Claude Fable 5.2, so they validate tool input in code.